Five engineers join Victor's robotics company mid-contract, and its Claude Enterprise organization has no spare seats. Victor is an Owner and wants them working on Monday.

A Primary Owner or Owner of a Claude Enterprise organization adds seats by clicking the pencil icon under Seats, entering the new seat counts, reviewing them and clicking "Upgrade" to confirm. New seats are prorated. To assign people, Victor clicks "Add member", or "Bulk add" for multiple users, which suits his five hires. He enters each person's email address, sets a role of User, Admin or Owner, and sends the invite. Users provisioned by SCIM, the directory sync from an identity provider, are handled differently, because their seats are assigned automatically from group mappings.